An event-planning app creates a credential store for each conference organizer so its agent can post schedule changes to Slack. When a conference ends, the developer wants a cleanup job that retires that organizer's store. In Claude Managed Agents, a beta feature, the store is a vault: it holds credentials for MCP servers, and sessions attach it by ID.

The Anthropic Java SDK archives a vault with one call that takes the vault's ID:

```java
client.beta().vaults().archive(vault.id());
```

No params builder is involved in this form of the call. A vault ID has the `vlt_` prefix, as in `vlt_01ABC...`, so the cleanup job can pass the ID that the app saved when it created the organizer's vault.